Editing block 2 of a Claude API prompt whose `cache_control` breakpoint sits on block 6 changes what the cache computes for block 6, even though block 6 is untouched. Altering block 6 directly has the same effect. The reason is that prompt caching does not fingerprint the marked block alone. It hashes all content through that block together, producing a cumulative prefix hash that differs after any change at or before the breakpoint.